**Q: Can I install a Claude Code plugin straight from a Git repo, or does it have to come from somewhere special?**

You can install it from the repository's address. Claude Code 2.1.337 added `/plugin install <git address>` in the terminal. You type or paste the address after the command, and Claude Code installs the plugin so that you can use it right away. Three address forms are accepted: a `git@` address, an `https://` address, and the short `owner/repo` form.

```
/plugin install owner/repo
```

Replace `owner/repo` with the real owner and repository name. The changelog lists this command form for the terminal, so an interactive Claude Code terminal session on version 2.1.337 is the place to type it.